**Recognizing a local session record**

Who ran a session, in which product, for which organization and workspace, and over what span of time: the Claude Compliance API answers these questions in one object. The user is in `user`, the product in `product_surface`, the ownership in `organization_uuid` and `workspace_id`, and the timing in `created_at` and `updated_at`. The remaining fields are `id`, `tags` and `truncated`. An object with this set of fields is a local session, and its `type` reads `"compliance_local_session"`.